Picture two internal applications on Claude Platform on AWS, a code review tool and a meeting summarizer, where only the first should have safeguards. If both send requests to one workspace that has the feature on, both are covered, whichever models they call. Each application therefore needs its own workspace. The one for the code review tool can't be the Default Workspace, since that workspace is unable to use the feature in question, the Enterprise Frontier Safeguards (EFS) beta.